**Input sanitization for AI agents**

Anthropic's guide "Zero Trust for AI agents" starts its treatment of input sanitization from a limitation: agents cannot reliably tell legitimate instructions apart from malicious payloads embedded in user input. The guide therefore places the check outside the agent. Input validation works as an external filter that rejects suspicious content before the agent processes it.

Experience with traditional technologies carries over only in part. SQL injection has well-defined patterns and arrives through constrained input fields. Agent inputs are freeform and unpredictable, so the guide regards simple enforcement rules as insufficient.

The guide describes the control at three capability tiers, each building on the one before it.

*Foundation*, the minimum viable level, consists of basic input validation and length limits. Input formats are validated against expected schemas, maximum lengths are enforced, and obviously malformed inputs are rejected.

*Enterprise*, the level that most organizations with significant deployments should target, adds content filtering with known attack pattern detection. Pattern matching looks for known injection techniques, encoded payloads are filtered, and inputs that contain suspicious instruction patterns are blocked. This filtering takes place before the data is passed to the agent, and the guide says it will catch more sophisticated injection techniques.

*Advanced*, aspirational for most organizations and a baseline for high-risk deployments or stringent regulatory requirements, is multi-layer validation with constitutional classifiers and spotlighting. Several detection methods run in sequence, AI-based classifiers trained on adversarial examples are used, and spotlighting techniques clearly delimit untrusted content.